**What infrastructure work has to happen before anyone logs in to Claude Desktop on our cloud provider?**

For Claude Desktop on 3P (third-party provider), start at the provider: enable or deploy the models, grant the inference role, and request enough quota for your users. Connect your identity provider (IdP) to the cloud provider and test sign-in with a small group. Open the required network hosts, and allow the app in endpoint security tools by its signing identity. Set budget alerts with the provider, and turn on cost attribution before the first user signs in.

You can build the app's configuration in the web-based Enterprise Admin Console. Alternatively, build it in the app and export it for mobile device management (MDM).